# Decision Guide: Where Should intent.md Files Live?

In Anthropic's AI-native SDLC playbook (Claude Academy), development starts from `intent.md`, a Markdown proto-spec that a person produces by brainstorming with Claude. Capturing intent this way has no prerequisites, but three pieces of infrastructure are needed:

- Claude access for people who are not engineers, through claude.ai or Cowork
- an agreed `intent.md` template
- a shared, version-controlled home for intent that the product owner watches

The third item, called the intent home, involves a choice that depends on how your code is organized.

| Your situation | Intent home |
|---|---|
| A single product | An `intent/` folder in the product repo, which is the simplest option |
| A monorepo | A directory |
| Intent that spans many repositories | A dedicated intent repo, which is only worth its overhead in this case |

The `intent/` folder has a practical advantage: the chain of artifacts stays next to the code derived from it.

**Who builds it.** The platform or engineering team does this setup once. A technical team member stands up the intent home and decides who can write to it. Write access needs a deliberate decision because many contributors will come from across the organization.

**What the home records.** Whichever location you pick, its Git history holds the governance evidence for this step. That evidence is the committed `intent.md`, with its author, its timestamp and its full revision history. The product owner is the approver, and the accept or reject decision that sends an intent into Stage 2: Design is recorded as the merge or the closing review.